Prompt optimization comes before new architecture when scaling a customer support chatbot built with Claude. A developer first makes sure the prompts are as effective as prompt engineering can make them. The other light option is to add more tools to the prompt, which can include prompt chains, and check whether the required functionality is reached that way. The application architecture can evolve as the chatbot's complexity grows, but both options are worth considering before further layers are added.